`POST /v1/organizations/spend_limits` creates a per-user override in the Spend Limits API, fixing a Claude Enterprise member at a chosen limit no matter what their group, seat tier or organization default would give them. Its counterpart, `DELETE /v1/organizations/spend_limits/{spend_limit_id}`, removes the override and puts the member back on the inherited limit. Note the edge case: when nothing exists to inherit, deleting the override leaves that member unlimited.